**Okta wants an exact redirect URI with a port number. How do I stop Claude Desktop from picking a different port at each gateway sign-in?**

Set `redirectPort` in the `inferenceGatewayOidc` object of Claude Desktop on third-party (3P). It fixes the loopback port for the sign-in redirect; unset, the app uses a free port each time. Providers that require an exact port match, such as Okta, need it, and you register `http://127.0.0.1:<port>/callback` there. Leave it unset for Entra ID, which accepts any loopback port.

The `redirectHost` attribute takes `127.0.0.1` or `localhost`. Choose `localhost` only if your registered redirect URI specifies it, and in that case register `http://localhost:<port>/callback`. The parent key is deprecated in favor of `inferenceIdpOidc` but keeps working.